Claude Code generates a daily summary each morning for Brendan MacLean, principal developer of Skyline at the MacCoss Lab. The email shows test failures, exceptions and open support threads pulled from Skyline's nightly test infrastructure, and it lands in his inbox before he sits down to work. Claude wrote the MCP server behind it in Python. That server draws from three separate relational data streams on a LabKey Server, team email, and code with release tags on GitHub.